**jq one-liner for a Claude Code status line field that might not exist?**

Append jq's `// empty` fallback to the path. For the 5-hour rate limit percentage:

```bash
jq -r '.rate_limits.five_hour.used_percentage // empty'
```

When the field is in the JSON that Claude Code sends to your status line command on stdin, you get its value. When it is missing, jq outputs nothing, so your script can skip that part of the line.

This field needs the guard. `rate_limits` appears only for claude.ai Pro, Max and Ultra subscribers, or behind a Claude apps gateway that sets a spend limit for you, and only after the session's first API response. The `five_hour` window may also be absent on its own. The same pattern suits other optional fields, such as `.vim.mode`.